**Handover memo: Claude API credentials when an engineer leaves the organization**

To: the data platform team
Re: Dana's last day and the jobs that call Claude

Dana leaves on Friday. Several of our jobs call the Claude API with Developer API keys, the secrets created in the Claude Console and sent with each request. Here is how her departure affects each one.

*The weekly report generator uses Dana's personal key.* A personal key stops working once its owner leaves the organization or is removed from it, so this job will lose access. The job runs unattended for the whole team, and the correct credential for that kind of workload is a service account key, which one person's exit does not break. Creating one is reserved for organization admins, so I have asked Wen to do it.

*The translation worker uses a service account key scoped to one workspace.* Dana's exit is not an end condition for it. It stops if the service account is archived. Because of its single-workspace scope, it also stops if the service account loses access to that workspace or the workspace is archived.

*The old prototype uses a legacy workspace key.* Keys of that type end when their workspace is archived.

*Expiration warnings.* Anthropic sends its advance email about an expiring key to whoever created the key, provided the key lasts at least 3 days. Dana created the prototype's key, so that notice is addressed to her and not to us. We will check dates ourselves in the Console's API keys table, which shows every key's expiration. Our rotation script can read the same information as `expires_at` from List API Keys and Retrieve API Key in the Admin API.